Discovery is an agent that one customer, quoted in Anthropic's public preview announcement, called "one of our most demanding agents." The customer said it moved Discovery onto Claude Managed Agents for Amazon Bedrock in a few days and kept every tool it had already built on AWS. It also reported that it "matched its accuracy at 41% lower model cost with every session leaving a trail in AWS CloudTrail."